**How does a Claude apps gateway decide which hosts Claude Desktop may reach, and can that list differ from the Claude Code one?**

By default the gateway derives Claude Desktop's egress allowlist from `sandbox.network.allowedDomains` in the matched policy. For a different list, set `coworkEgressAllowedHosts` in the policy's `desktop` block, which needs Claude Code v2.1.232 or later on the gateway server. That value replaces the derived list and isn't merged with it.

Be careful with wildcards. If the allowlist the gateway serves contains `*`, and the gateway doesn't also serve Claude Desktop's `allowedWorkspaceFolders` setting, Claude Desktop doesn't turn on the Bash sandbox in the Code tab.